**Q: I'm new to this and a bit nervous. Say the Clinical Trial Forecast skill is piecing a trial record together from web search and can't find some detail. What goes in that field?**

The field stays empty, as null or []. Anthropic's Clinical Trial Forecast skill (anthropics/life-sciences repository) tells Claude to fill only the fields that a search result states and to copy each value as given. It also sets an order of preference: the registry's own page text comes first when a result shows it, followed by the sponsor's releases and publications. Records are built this way only in a run with no registry connector and no web fetch that may use web search.